**Why a healthy Claude Code machine can report no retention sweep**

A laptop that sat unused, a terminal session left open for a long time, and a session closed quickly can all look silent on a retention dashboard. The unused machine ran no sweep and keeps its data until Claude Code next launches. The long session produced no further sweeps, because Claude Code sweeps at most once per session. The short session exited before its sweep finished, so nothing was emitted, which also happens when an unexpected error stops a sweep. For these reasons, a missing `retention_sweep` OpenTelemetry event doesn't by itself indicate a failure.